**Q: Can I find out whether my request format is valid before committing a whole dataset to Claude's Message Batches API?**

Yes. Take one request with the shape you plan to batch and dry run it against the regular Messages API. If the parameters are malformed, you find out from a single call and avoid validation errors across the batch. This is worth the step because a submitted batch can't be modified; fixing it means canceling and submitting a new one.

For a very large dataset, also consider splitting the work into several batches, which keeps each one easier to manage. A single batch is limited to 100,000 requests or 256 MB, whichever is reached first.